Vertex AI is one of five platforms for which Anthropic's C# SDK offers a provider package; the others are Bedrock, Foundry, AWS and Google Cloud. All five providers are kept in the anthropics/anthropic-sdk-csharp repository together with the core SDK and the MCP helpers. A developer writing C# for Vertex AI should look for Anthropic.Vertex, and its release notes are in that package's individual changelog.